**Decision guide: Claude Code 2.1.359 on Bedrock, Vertex, Foundry or a gateway**

Claude Code 2.1.359 (January 5, 2027) changed several defaults for people who reach models through a cloud provider or a gateway. Find the cases that match your setup.

**Is your model named by a gateway alias or a Foundry deployment name, or is it Mythos Preview?** The default effort level dropped from high to medium for Mythos Preview and for model names Claude Code doesn't recognize, which matched the default for current models. Accept medium, or run `/effort high` to stay on high.

**Are you on Bedrock, Vertex AI or the Claude apps gateway?** Effort became on by default there, even for unrecognized model names such as newer models and inference profile ARNs. If requests start failing behind a proxy as a result, set:

```
CLAUDE_CODE_MODEL_CAPABILITIES=-effort
```

**Is Claude Desktop on the same computer?** On Bedrock, Vertex, Foundry and gateways, Claude Code began loading the plugins and skills that Claude Desktop offers, once Claude Desktop also has 2.1.359. Uninstalling Claude Desktop doesn't remove them. If you don't want them, set both `syncClaudeAiPlugins` and `syncClaudeAiSkills` to `false`.

**Do you switch between providers?** `--continue`, `--resume` and `/resume` began asking before they pick up a session from a different provider. A script that uses `-p` gets no question: Claude Code stops.